**Q: I'm new to the Rapid7 Platform MCP plugin for Claude. Which of its tools have to do with searching logs?**

Look for the `mcplogsearch` prefix. The Claude marketplace listing for Rapid7 Platform MCP puts six tools under it:

```
mcplogsearch.mcp_log_search_inspect_log
mcplogsearch.mcp_log_search_list_logs
mcplogsearch.mcp_log_search_list_pcqs
mcplogsearch.mcp_log_search_query_logs_poll
mcplogsearch.mcp_log_search_query_logs_start
mcplogsearch.mcp_log_search_query_pcq
```

By name, one of the six is an `inspect` tool (`inspect_log`), two are `list` tools (`list_logs` and `list_pcqs`), and three are `query` tools (`query_logs_poll`, `query_logs_start` and `query_pcq`). Every one of them begins with `mcp_log_search_` after the prefix. The plugin's remaining four tools sit under a separate prefix, `mcpidrcore`.